**Hi! Our Inference hooks server handles conversations nicely. A teammate says we'd need a second, differently built webhook to look at files before they're saved. True?**

A different protocol isn't needed. Turn on **Check files** for your Claude Enterprise organization, and your AI security server (the HTTPS service Anthropic calls for verdicts) receives a file frame in the same way it receives other frames: as a signed `POST`. The body's top-level `type` is `"file"`.

Two details matter. The frame covers only files that a file check covers, so don't expect one for anything outside those checks. It's also sent before the file is stored, with Anthropic waiting until your server responds or the verdict timeout elapses.